**Q: Different people in our tenant need different settings in the Claude Office add-in. Some need their own connection values, and others need particular MCP servers and skills. What does the install plugin offer for that?**

A: The `claude-for-msft-365-install` plugin for Claude for M365 has two per-user commands, and they cover different things.

For connection values, run the command that writes them per user via Microsoft Graph extension attributes:

```
/claude-for-msft-365-install:update-user-attrs
```

For per-user MCP (Model Context Protocol) servers, skills and dynamic config, run the command that builds a bootstrap endpoint:

```
/claude-for-msft-365-install:bootstrap
```

Both are slash commands that become available inside Claude once the plugin is installed, for deployments through an LLM gateway, Amazon Bedrock, Google Cloud Vertex AI or Microsoft Foundry.